**Q: New here. Claude Code printed a list of providers my organization "allows" and refused to continue. What's checking this, and when?**

Your organization's managed settings include an `allowedProviders` list, which names the API providers Claude Code may use. The refusal has two possible causes: your session's API provider isn't on the list, or the session uses an endpoint that isn't pinned the way the matching entry requires. It can appear at startup, before a login, or when a session next contacts the API. The message opens with the permitted providers, for example:

```text
Your organization's managed settings allow Claude Code to use: Anthropic API, Amazon Bedrock.
```

Follow the steps the message gives under `To continue:`.